**A teammate thinks `cache_control` has no place on tool results. Our Claude agent pulls back big search results every run. Are they right?**

They're mistaken. With the SDK tool runner (beta), which executes tools and sends their results back to Claude, you can add `cache_control` to a tool result to enable prompt caching on it. It is most useful when a tool returns a large amount of data that you want cached for subsequent API calls, and document search results are the standard example.

How you attach it depends on the language. Python, TypeScript, PHP and Ruby can set it on the `tool_result` block itself. Go and Java set it on an inner content block that the tool returns. The C# runner currently offers no way to modify tool results before they are appended.